**Q: I want to run Claude Gateway on Google Cloud, but my team manages infrastructure with Terraform, not shell scripts. Is there something for us?**

Yes. The anthropics/claude-code GitHub repository has a directory, `examples/gateway/gcp/terraform/`, that is the Terraform equivalent of the `setup.sh` script one level up in `examples/gateway/gcp/`. Where `setup.sh` scripts the walkthrough end to end with `gcloud`, the Terraform version lets end-users provision and manage Claude Gateway on Google Cloud Run with `terraform apply`.

Keep its status in mind before adopting it. The Claude Gateway on Google Cloud files, Terraform included, are provided as a working example rather than a supported production deployment, and you are expected to adapt them to your own environment.